Before deploying a new Amazon S3 bucket for Enterprise Frontier Safeguards (beta), read the IAM role names in the CloudFormation or Terraform file you received. Names that are fixed, like `anthropic-efs-ingest`, are a reason to leave the file unexecuted and reach your Anthropic account team. That holds even when the file came directly from the Claude Console's **Connect storage** dialog.